If a Messages call to the Claude API is rejected in one particular workspace, check which role the Developer API key's owner holds there. Some roles, Workspace Billing and Workspace User among them, aren't allowed to send Messages requests. Naming such a workspace in the `anthropic-workspace-id` header yields a message like "The account linked to this API key does not have permission for this endpoint." The status is 403 and the error type is `permission_error`.